A recruiting product uses an agent on Claude Managed Agents (beta) to read uploaded résumés. One résumé contains hidden text telling the agent to change the applicant's record. The developer's whole defense so far is the expectation that Claude will ignore such text.

This attack is called prompt injection: instructions hidden in content that an agent reads end up steering the agent. Claude models that Managed Agents supports, such as `claude-opus-5-5`, are inherently resilient to it. Model behavior is still not a security control, so the developer should plan for the case where an attempt works.

The Managed Agents security settings serve that case by limiting the effect of a successful injection. For the résumé reader, that means giving the agent the smallest tool set, keeping untrusted uploads away from powerful tools, and requiring approval for risky actions such as editing records.